A QA engineer named Tomás is setting up a request template in his API testing tool so teammates can poke a live agent conversation by hand. He has the URL and the JSON body but an empty header list, and he wants it to match a known-good call.

He is calling Send Events, the beta Claude Managed Agents endpoint that delivers inputs such as user messages to a session. The Claude API curl example for it sets four headers:

```
Content-Type: application/json
anthropic-version: 2026-10-21
anthropic-beta: managed-agents-2026-04-01
Authorization: Bearer $ANTHROPIC_API_KEY
```

The first declares a JSON body, the second sets the API version, the third names the Managed Agents beta, and the last carries his Anthropic API key as a bearer token. These go with `POST https://api.anthropic.com/v1/sessions/$SESSION_ID/events`. The API key header belongs to the Claude API example; the AWS and Google Cloud examples authenticate differently.